A scrum master wants to book her team's daily check-in by typing one line in Zoom chat, and she asks the developer beside her which parts would have to cooperate for that to work.

The Team Chat bot use case in the Zoom plugin (Anthropic's knowledge-work-plugins repository) shows this as skill chaining, where several skills each handle one step of a request. Its example command is:

`/bot schedule a team standup tomorrow at 10am for 30 minutes`

The flow has four steps:

1. zoom-team-chat receives the command via webhook.
2. The LLM parses a "create_meeting" intent from it.
3. zoom-rest-api creates the meeting.
4. zoom-team-chat sends a confirmation with buttons.

The developer can point out that zoom-team-chat appears at both ends, taking in the request and reporting back, while zoom-rest-api does the actual meeting creation in the middle.